After an afternoon of brainstorming, a second-year graduate student has six thesis ideas and likes all of them. He needs a way to find their weak points before he brings them to his committee.

Phase 3 of the Intuition Pumps workflow, part of the scientific-problem-selection skill in Anthropic's Bio-Research plugin, is built for this step. It follows idea generation, because ideas must be evaluated critically once they exist. The phase tests them against five common traps:

1. The Truffle Hound: mastering one system or technique and neglecting questions of biological import.
2. Applying Existing Tool to New System: risking crowding and incrementalism.
3. Jumping on the First Idea: reverence in place of skepticism.
4. Too Many Fixed Parameters: a poor technique-application match.
5. Too Few Fixed Parameters: paralysis.

Each trap comes with a self-check question that the student can ask of his ideas.